Sofia is writing a test fixture for a service that edits customer records in the Claude API. She isn't sure whether a successful edit returns an empty acknowledgement or the record itself.

The Claude API's Update User Profile endpoint, `POST /v1/user_profiles/{user_profile_id}`, returns a `UserProfile` object, the record of an entity that a platform serves through the API. Its `type` is `"user_profile"`. The example 200 response also includes `id`, `access_type`, `created_at`, `updated_at`, `enforcement_actions`, `enforcement_status`, `external_user_details`, `metadata`, `name` and `programs`. An excerpt, without the nested `external_user_details` and `programs` objects:

```json
{
  "id": "uprof_011CZkZCu8hGbp5mYRQgUmz9",
  "access_type": "application",
  "created_at": "2026-03-15T10:00:00Z",
  "enforcement_actions": [],
  "enforcement_status": "unrestricted",
  "metadata": {},
  "name": "Example User",
  "type": "user_profile",
  "updated_at": "2026-03-15T10:00:00Z"
}
```

Her fixture should model a profile object with these fields.